The effort parameter is the control for thinking depth on Claude Fable 5.2 (`claude-fable-5-2`). It steers adaptive thinking, the always-on mode in which the model decides how much to think, and it governs three things together: thinking depth, latency, and cost. On the Claude API, its default for Claude Fable 5.2 is `high`. The level is meant to be chosen for each workload.